Claude Sonnet 5.5 has two prompt caching factors at `high` effort on Anthropic's 478-problem SWE-bench Pro subset, one for each cache-read price. The factor is uncached cost divided by the cost a customer is metered on the Claude Platform, and a cache read is the charge for prior prompt tokens served from the cache. At the launch price of $0.20 USD per million tokens the factor is 2.8. At $0.10 USD per million tokens it is 3.1, so the cheaper read makes caching save more.